A `tool_result` is the block that passes a tool's output back to Claude through the Claude API. When thinking is enabled, the request that carries the `tool_result` also contains every block from the previous turn. One of those blocks is the thinking block that came with the tool request, and it should be included whole, unmodified, and with its signature.